An IT administrator is budgeting time to roll out a coding agent that decides on its own which commands are safe, and she wants to know how much configuration to expect. Garner Health's experience with Claude Code's auto mode is one data point. In auto mode, a classifier evaluates each action and blocks those that look potentially harmful. At Garner, according to Anthropic's August 7, 2026 article "Running auto mode in production," that classifier needed little tuning out of the box. Platform engineering manager Evan Magnussen made one adjustment: he configured auto mode not to approve actions that communicate with other people, such as sending Slack messages or emails. His reason was that he personally doesn't like Claude acting on his behalf when he is communicating with another person.